Is the installed package new enough to let the Claude Messages API hold a conversation between requests? For TypeScript `@anthropic-ai/sdk` and PHP the threshold is 1.2.0. Python `anthropic` and Ruby need 2.2.0, and Go `github.com/anthropics/anthropic-sdk-go/v2` needs v2.2.0. Java requires 3.2.0, while C# `Anthropic` requires 13.2.0. Below those numbers, an Anthropic SDK has no support for the message threads beta: it lacks the thread helper, the `thread` request parameter and the `thread` option on the tool runner.